**I look after observability and gateway config. Going from self-hosted Claude Managed Agents 0.18.0 to 0.20.0, which of my settings behave differently?**

Three areas differ between those releases.

- **Custom headers:** 0.20.0 reads an underscore in an `inference.headers` name as a hyphen, and the server doesn't start with a reserved or repeated name.
- **Trace export:** when you export traces, the server forwards a caller's `tracestate` header as well as `traceparent`. MCP servers and model gateways that reject unknown headers must allow it.
- **Log export:** 0.18.0 ignores `OTEL_LOGS_EXPORTER`, while 0.20.0 acts on it. Unset it unless you want the server log exported. The value `otlp` sends the log, whose lines can identify people, to your OpenTelemetry collector, and anything other than `otlp`, `console`, or `none` prevents startup.